`listing-buyability` is a skill of the Amazon Selling Partner plugin, a beta plugin on the Claude marketplace that connects Seller Central to Claude. Per the plugin's page, the skill diagnoses why a seller's listing isn't buyable and relays the specific reason plus the next step. It checks the three things that make a listing buyable, two of which are a complete product and a valid purchasable offer.